A tester on Daniel's team files a bug: "I chose a higher effort in the dropdown, the preference was saved, but the chat I had open didn't change." Daniel's app, built on Claude's TypeScript Agent SDK, handles that dropdown by calling `updateSettings()` with the `"userSettings"` source (TypeScript SDK v0.3.277 or later).

This is expected behavior. Saving `effortLevel` with `updateSettings()` sets the default for the current model in later sessions, while the running session keeps its current effort level. To change the open chat too, Daniel adds a call to `applyFlagSettings()`, which changes settings on a running session without restarting the query:

```typescript
// q is the Query for the open session
await q.applyFlagSettings({ effortLevel: "xhigh" });
```

The new level applies by the next turn. `applyFlagSettings()` is available only in streaming input mode, and the Python SDK has no equivalent method.